**Q: I've built plenty of stress cases by hand. Can Claude for Excel do sensitivities and a downside on a credit spread, and when should I run them?**

It can do both. For sensitivity, ask Claude for Excel for a covenant cushion view, for example at +/- 5% revenue and +/- 100bp (basis points) on an assumption such as a lease. For a full downside scenario, have it build a new tab:

```
build me a downside scenario in a new tab — revenue down 10%, gross margin down 200bp, hold opex flat. show me where covenants break
```

On timing, build the downside case after you have signed off on the base case. These requests go in the Claude for Excel sidebar with the spread workbook open.